**Review the effect on linked organizations before accepting**

Getting access changes things for the organizations that a Claude Platform company has linked in the Verification Portal, and the company has no way to reverse its acceptance on its own. For that reason it reads up on those changes first, and only then confirms the program requirements and accepts. The agreement in question applies equally to a company that wants Enterprise Data Controls and one that wants Enterprise Frontier Safeguards (EFS, in beta), because one set of terms covers both.